The trading multiples table in S&P Global's Corporate Development tear sheet (tear-sheet skill, anthropics/financial-services) sets a public target beside its peers and a Peer Median column. Four metrics form the rows: EV/Revenue (NTM), EV/EBITDA (NTM), Revenue Growth % and EBITDA Margin %, where EV is enterprise value and NTM is next twelve months. If the user provided comps (comparable companies), each gets its own column. If not, Claude is told to use the competitors tool to identify 3-5 public peers.